**Two questions that decide the reinstall flags**

Ask one question before reinstalling the sandbox chart of self-hosted Claude Managed Agents, and another if the attempt fails. Beforehand: is this Helm 4, on a deployment originally installed from the archive's Kustomize overlay? With both true, `helm install` needs `--server-side=false`. After a failure: is the conflict limited to `.spec.replicas`? If it is, repeat the reinstall step with `--force-conflicts` on the install command:

```bash
helm install cma kubernetes/chart --namespace cma -f cma-values.yaml --wait --force-conflicts
```